**Worked Example: Applying choose-zoom-approach to Two Requests**

The partner-built Zoom plugin in Anthropic's knowledge-work-plugins repository contains choose-zoom-approach, a skill that tells Claude how to select a Zoom architecture. Every recommendation is supposed to contain one recommended path, the minimum supporting components, the hard constraints and tradeoffs, and the immediate next implementation step. Two hypothetical requests show how the skill's rules feed into that output.

*Request 1: a developer wants a bot for Zoom meetings that extracts media in real time.*

The skill's table covers real-time media extraction and meeting bots in a single row, which names the RTMS surface plus the Meeting SDK when needed. RTMS is the recommended path, and the Meeting SDK is listed as a supporting component only if the bot needs it. The Video SDK is not to be recommended if the developer needs Zoom meeting semantics. The mirror-image guardrail bars recommending the Meeting SDK to someone who needs a fully custom session product.

*Request 2: a team wants stable, scheduled backend actions and also an AI agent that explores Zoom data.*

Zoom MCP is the skill's primary surface for AI-agent tool workflows over Zoom data, which matches the second half of the request. The first half is deterministic backend automation, and the skill tells Claude not to replace that with MCP-only guidance. Since the team needs stable system actions and AI-driven discovery together, the preferred path is the hybrid `rest-api + zoom-mcp`, which combines the Zoom REST API with Zoom MCP.

In both cases the response is completed by stating the hard constraints and tradeoffs and naming the step to implement immediately.